**Where the image digests for a new MCP tunnel host come from**

You don't pick fresh image digests when adding a Docker Compose host to a Claude Enterprise MCP tunnel. The host that was set up first already has them in its `.env` file, together with the tunnel's ID (`tnl_01...`, stored as `TUNNEL_ID`) and domain (such as `abc123.tunnel.anthropic.com`, stored as `TUNNEL_DOMAIN`). The reference `us-docker.pkg.dev/anthropic-public-registry/images/tunnel-gateway@<gateway-digest>` goes in `PROXY_IMAGE`, while `us-docker.pkg.dev/anthropic-public-registry/images/tunnel-client@<client-digest>` goes in `TUNNEL_CLIENT_IMAGE`.